An esports tournament platform automates its Anthropic setup with one powerful provisioning job. The job adds members, sends invites, and creates workspaces. Now the engineer wants it to create every sign-in rule as well, including a rule for a second administrative job.

The job holds a Workload Identity Federation access token, minted from an identity provider's JWT under a federation rule with the `org:admin` scope. That scope opens the Admin API for resources such as organization members, invites, workspaces, and API keys.

Over federation itself, the token has less power. It can create or modify only rules scoped to `workspace:developer` or `workspace:inference`. It also cannot update an issuer that backs a rule with any other scope. Rules for the match-commentary workers can be automated if they use one of those two scopes, but another `org:admin` rule is beyond what this token can create.